**What does the Phase 1 file in asset-comps contain, and how does it describe the drug being analysed?**

Phase 1 of the asset-comps skill in anthropics/life-sciences writes `enumeration.json`, which has four top-level parts: `subject_asset`, `competitors`, `threat_summary` and `anomaly_flags`. The `threat_summary` groups drug names into four levels:

```json
"threat_summary": {
  "level_1": ["drug1", "drug2"],
  "level_2": ["drug3"],
  "level_3": ["drug4"],
  "level_4": ["drug5"]
}
```

The drug under analysis is the `subject_asset`. Its record covers name, company, indication, primary target, mechanism class, development stage in the indication with region, headline clinical data in `key_data`, and `sources`. The `stated_timeline` field holds company-stated milestones, or "Not publicly available". The indication carries the marker "(assumed)" only if the run chose it.